**`max_retries = 10` and the body of each continuation**

`max_retries = 10` limits a Python loop to ten continuation requests for long-running Agent Skill work in the Claude Messages API. Every pass inspects `response.stop_reason` and exits unless it equals `pause_turn`, the signal for a paused Skill operation. Otherwise the loop appends the response content as an assistant turn and resends the same `skills` and `tools` with the container ID. Here `skills` and `tools` hold the lists from the first call.

```python
max_retries = 10
for _ in range(max_retries):
    if response.stop_reason != "pause_turn":
        break
    messages.append({"role": "assistant", "content": response.content})
    response = client.messages.create(
        model="claude-opus-5-6",
        max_tokens=4096,
        container={"id": response.container.id, "skills": skills},
        messages=messages,
        tools=tools,
    )
```